Finance says the invoice-matching bot costs too much, while the accounts clerks say it answers too slowly. The engineer who owns its Claude API integration has been keeping two spreadsheets, one for seconds and one for dollars, and they never line up.

The claude-api skill pairs two sibling workflows for these goals. `latency-optimize` shortens the wait per completed task, and `cost-optimize` lowers spend. When both goals matter, every results table carries a column for each, so a faster option and its price sit in the same row.

The latency workflow also reports seconds, quality and cost together. Where a result depends on paying more, it shows beside that result what the changes that add no cost achieve alone. If the engineer agrees to start `cost-optimize` from the latency work, that yes only starts it: its sign-offs and billed runs each need their own yes.